A product marketer has a dense spec, a pile of finished tickets, and a recorded demo, and needs customer-ready news from each. The core LaunchNotes product uses Claude to power three features that match those inputs, according to Anthropic's case study. The first is an embedded AI writing assistant that can turn any PRD (product requirements document) or tech spec into a marketing-grade announcement in seconds. The second is a direct Jira integration that automatically creates announcements from any epic or set of issues. The third is Loom video transcription with announcement synthesis, which suits the recorded demo. These features belong to the core LaunchNotes product, which is distinct from Graph, the company's newer developer productivity solution.